At a regional bank's engineering office, developers keep personal AWS profiles in `~/.aws`, and the administrator, Luis, prefers to put the company's Claude profile somewhere else. His first idea is a symlink from a new folder to a config file on another path.

Claude Desktop on 3P with Amazon Bedrock has a key for choosing the location: `inferenceBedrockAwsDir`, shown as **AWS config directory**. It is a string, available since version 1.2581.0, and it points to the folder that holds the AWS config and credentials files. When no bearer token is set, it defaults to `~/.aws`, so Luis needs it only for a different folder.

The symlink idea has to go. The AWS files should be regular files, not links, in a folder of their own. If a profile uses a `credential_process` program, Luis should keep that program where the user cannot write.